**Q: How do I add one of the marketplaces that claude.ai offers me to Claude Code?**

There are two routes, both needing Claude Code v2.1.273 or later and terminal sessions where plugins sync from your claude.ai account.

Inside a session, run `/plugin`, open the **Marketplaces** tab, and select the claude.ai marketplace you want.

From the shell, list the marketplaces, look for the name under `From claude.ai:`, and add it with the `--claudeai` flag:

```bash
claude plugin marketplace list
claude plugin marketplace add --claudeai claudeai-organization-library
```

One exception: git-based marketplaces in that list come with a printed source, and you add those by the source instead of with `--claudeai`.